Zoom's `app_deauthorized` webhook, sent when a user removes a public app, has three top-level fields: `event`, `event_ts` and `payload`. The payload holds `account_id`, `user_id`, `signature`, `deauthorization_time` and `client_id`. The zoom-oauth skill in the partner-built Zoom plugin for Claude shows this sample:

```json
{
  "event": "app_deauthorized",
  "event_ts": 1740439732278,
  "payload": {
    "account_id": "ACCOUNT_ID",
    "user_id": "USER_ID",
    "signature": "SIGNATURE",
    "deauthorization_time": "2019-06-17T13:52:28.632Z",
    "client_id": "CLIENT_ID"
  }
}
```